**`[McpServerTool]` and `[Description]` in the C# MCP SDK**

`[McpServerTool]` is the attribute that declares a method as a tool in the C# SDK for the Model Context Protocol (MCP), a tool being a function that the LLM can call with user approval. It is paired with `Description("...")`, which states what the tool does. Each input parameter gets a `[Description("...")]` of its own. The forecast tool of the MCP weather tutorial shows the pattern:

```csharp
[McpServerTool, Description("Get weather forecast for a location.")]
public static async Task<string> GetForecast(
    HttpClient client,
    [Description("Latitude of the location.")] double latitude,
    [Description("Longitude of the location.")] double longitude)
```